# Code review: a shared Claude Code project settings file

A pull request adds this file to a repository as `.claude/settings.json`, the project settings that Claude Code reads for everyone who checks out the code. The author wants teammates to use the team's self-hosted cloud environment and to have Remote Control connected in every session.

```json
{
  "remote": {
    "defaultEnvironmentId": "ccpool_..."
  },
  "remoteControlAtStartup": true
}
```

**Comment on `defaultEnvironmentId`.** The `remote.defaultEnvironmentId` key sets the default environment for cloud sessions created from the CLI, but this value will have no effect here. An ID starting with `ccpool_` identifies a self-hosted environment, and Claude Code ignores such IDs in project and local settings, so that a committed file can't move someone's sessions to a self-hosted environment they never chose. Moving it to `.claude/settings.local.json` won't help. It has to come from user settings, managed settings, or the `--settings` flag. After checking out this branch, run `/remote-env` to see the ignored value.

An Anthropic-hosted ID, which starts with `env_`, would work in this file. It obeys standard settings precedence, so it would override each teammate's user-level pick.

**Comment on `remoteControlAtStartup`.** A value of `true` asks Claude Code to connect Remote Control whenever an interactive session starts, whereas `false` makes it wait for the `/remote-control` command. From project or local settings, only `false` counts, because Claude Code ignores `true` there. Teammates who want auto-connect can enable **Enable Remote Control for all sessions** in `/config`. With the key unset, the auto-connect default applies. Anyone upgrading should know that a value left in `~/.claude.json` by an older version is still read.

**Requested change.** Remove both keys from this file.